During a tidy-up of a cheese-and-wine pairing app, a developer deletes the request line about reasoning, having learned that Claude Opus 5.6 reasons by default. The pairings keep coming, but the "why this bottle" notes shown to sommeliers go blank.

The deleted line did two jobs. On Claude Opus 5+ and Sonnet 5+, omitting `thinking` does give adaptive thinking. It also leaves `display`, the field that controls whether thinking text is shown, at its default of omitted, so that text is empty. Seeing a summary takes an explicit parameter, restored here in the Anthropic Python SDK:

```python
with client.messages.stream(
    model="claude-opus-5-6",
    max_tokens=64000,
    thinking={"type": "adaptive", "display": "summarized"},
    messages=[{"role": "user", "content": "Pair a wine with aged gouda"}]
) as stream:
    for event in stream:
        if event.type == "content_block_delta" and event.delta.type == "thinking_delta":
            print(event.delta.thinking, end="", flush=True)
```

Claude Opus 5.6 delivers the summary when its thinking block finishes.